**Q: How do I grab an Entra token from the command line to call Claude in Microsoft Foundry?**

Use the Azure CLI, Microsoft's command-line tool that you run as `az`. This command gets Microsoft Entra ID tokens:

```bash
az account get-access-token
```

You can then use such a token to authenticate calls to Claude in Microsoft Foundry. The Azure CLI counts as an optional prerequisite, so install it if you want tokens this way and skip it otherwise. The required prerequisites are an active Azure subscription, access to the Foundry portal, and an Azure RBAC role for your Foundry resource. Installation instructions for the CLI are at https://learn.microsoft.com/en-us/cli/azure/install-azure-cli.